By default, a single push through a self-hosted Claude Managed Agents server can send up to 2 GiB (`2147483648` bytes), and each server handles up to `32` Git requests at the same time. The push size can go no lower than `1048576` bytes and is controlled by `git.max_push_bytes` (`CMA_GIT__MAX_PUSH_BYTES`). The simultaneous request count can go as low as `1` and is controlled by `git.max_concurrent_transfers` (`CMA_GIT__MAX_CONCURRENT_TRANSFERS`).